A reader looking for valuation and estimates in one of these earnings update reports would turn to Pages 8-10, and for the revised investment thesis to Pages 6-7. Guidance and key metrics sit on Pages 4-5, after the detailed analysis of results on Pages 2-3 and the opening page of summary and quick takeaways. An appendix, when one is needed, comes last on Pages 11-12. This page plan is set out in Step 13 of the earnings-analysis skill's workflow in anthropics/financial-services.